**Q: A developer signed in to our org in Claude Code, but our Enterprise Admin Console settings aren't applying, and `/status` says `Cloud gateway`. What's going on?**

`Cloud gateway` in `/status` marks a session that follows a gateway's own settings. This happens on a computer with no managed settings when the developer signs in to your organization while still signed in to a Claude apps gateway. Sessions stay on that gateway, your console settings don't apply, and the sign-in prints `Claude Code still uses the gateway at`. The **Allow sign-in from Claude Code in terminals and IDEs** switch doesn't stop such a session. `forceLoginOrgUUID` in the computer's managed settings limits it. The developer can fix their own machine by running `claude auth logout` and signing in to your organization again, after removing `forceLoginMethod` and `forceLoginGatewayUrl` from their settings if `forceLoginMethod` is `gateway`.